Claude's memory import, according to Anthropic, brings over what matters in under a minute. Anthropic pitches the feature to people who have spent months teaching another AI how they work, arguing that this context shouldn't disappear because they want to try something new. The company says Claude can import what matters, so that a user's first conversation with it "feels like your hundredth."